**Q: So context management on the Claude Developer Platform isn't only for coding, correct? I think Anthropic also described research and data work.**

Correct. Anthropic's September 29, 2025 announcement gave use cases for both, each pairing the memory tool (file storage outside the context window) with context editing (automatic clearing of stale tool calls and results).

For research, memory stores key findings while context editing removes old search results. Anthropic said this builds knowledge bases that improve performance over time.

In data processing, agents store intermediate results in memory and context editing clears the raw data. This lets agents handle workflows that would otherwise exceed token limits, according to Anthropic.